Organization owners in Claude for Government see the same list of Config settings as tenant administrators, and almost all settings can be set at either level. Some entries, though, are visible on an organization's page and never editable there, because setting them is reserved for a tenant administrator. No lock is needed to produce that read-only state. The settings that behave this way are **Compliance API** and **Let organizations manage their own seat tiers**.